**Tagging contacts through Claude**

Tag work from Claude is covered by a set of tools on one marketplace connector. The names `create_contact_tag` and `add_tag_to_contact` refer to making a tag and attaching one to a contact. The names `list_tags`, `get_tag` and `get_contact_tags` refer to retrieving tags. These five tools come with the ActiveCampaign connector, listed in the Claude marketplace.